Next week a data analyst named Joaquín demos a city question-answering notebook on a meeting-room projector. The cell output is a wall of log lines and agent reasoning, and the final answer is small and hard to find from the back row.

The Claude Cookbook notebook "Multi-document agents" (March 2, 2024), written in Python with LlamaIndex and Claude Opus 5.5 (`claude-opus-5-5`), renders each answer as HTML in Jupyter. After a query on `query_engine`, the top-level engine that routes a question to one city's agent, the final text is in `response.response`. The notebook wraps that text in a paragraph with a 20px font:

```python
from IPython.display import HTML, display

response = query_engine.query("Summarize about the sports teams in Boston")
display(HTML(f'<p style="font-size:20px">{response.response}</p>'))
```

`HTML` and `display` both come from `IPython.display` and need importing once. Joaquín can repeat the `display` line after every query, as the notebook does for its Toronto, Houston, Boston and Chicago examples.